`CMA_SANDBOX_WORKSPACE_KEEP` and `dispatcher.retentionDays` are the settings behind the idle limit on a self-hosted Claude Managed Agents server, the point after which an idle session can lose its `/workspace` volume. The first lives in `.env` and applies to Docker Compose. The second applies to Kubernetes. Pausing an agent doesn't necessarily suspend either one, because idle time can keep counting for as long as the pause lasts.